A DevOps engineer keeps his editor settings in a dotfiles repository, and Zed's `keymap.json` is a symlink into it. He wants Shift+Enter to insert a newline in the Claude Code CLI running in Zed's terminal.

Zed normally needs `/terminal-setup` run once, and that Claude Code command merges a Shift+Enter binding into `keymap.json`. His setup is an exception: when the keymap is a symlink, he has to add the keybinding himself.

Other situations also end in a manual step. If Claude Code can't read or parse the keymap, can't back it up, or can't verify the merged result, it leaves the file unchanged and prints the keybinding block for the user to add. A colleague whose keymap fails to parse would copy that printed block into the file. Until the binding is in place, Ctrl+J adds a line break without setup.